**Q: I assumed every Claude model emits todo tool calls in the Python Agent SDK, but on a newer model I see none. What options should I pass?**

Not every model has them. From Claude Code v2.1.268, the task-tracking tools (`TaskCreate`, `TaskGet`, `TaskUpdate`, `TaskList`, `TodoWrite`) are available by default only on Claude Opus 4.7, Claude Sonnet 4.6, Claude Haiku 4.5 and earlier models. Other models need an opt-in. This setup works for monitoring todos:

```python
options = ClaudeAgentOptions(
    max_turns=15,
    permission_mode="acceptEdits",
    env={"CLAUDE_CODE_ENABLE_TODO_TOOLS": "1"},
)
```

The `env` entry keeps the Task tools on models where Claude Code otherwise doesn't provide them, and Python merges it on top of the inherited environment. `permission_mode="acceptEdits"` auto-approves file edits, and `max_turns=15` sets the turn limit. Opt in only when your application reads those tool calls.